Oleg's team rewrote a service from scratch on a branch that shares no history with the default branch. His scripted `claude -p` bug check refuses to start and says the review would cover every file.

Ultrareview, Claude Code's research preview cloud code review, has a fallback for this case. When a branch shares no history with the base branch, or the repository has no base branch, it reviews every tracked file. The fallback requires a full clone and applies the same size limits, by default 500 files and 8,000 lines, values that can change.

It launches only when the user confirms in the launch dialog or runs the `claude ultrareview` subcommand themselves. In `claude -p` and anywhere else neither happens, it refuses and points to an interactive session. Oleg can run `/code-review ultra` interactively and confirm, or run `claude ultrareview` himself.